Declaring a kind of persistent UI state for the anthropics/claude-agent-sdk-demos email agent means giving it an ID, a name, a description and a starting value. In the examples of the demo's UI State and Components Specification, which is a design spec, a TypeScript file does this by exporting a constant called `config` with the keys `id`, `name`, `description` and `initialState`. That constant is typed as `UIStateTemplate`, parameterized by the state type, as in the contact tracker example:

```typescript
export const config: UIStateTemplate<ContactTrackerState> = {
  id: "contact_tracker",
  name: "Contact Relationship Tracker",
  description: "Tracks relationships and interactions with contacts",
  initialState: { contacts: {} }
};
```